**What Anthropic can see in a linked cloud account**

Before Anthropic accepts that an AWS account, a Google Cloud project or an Azure subscription can be linked to your Anthropic organization, it verifies a setup inside that account. The link is requested in the Verification Portal (https://portal.anthropic.com), and the short setup in the cloud grants what is called verification access. What that access covers depends on the cloud.

On AWS, the setup gives Anthropic a role named `AnthropicVerification`. The role has a single permission, which is to read its own definition.

On Google Cloud, Anthropic receives read-only access to two things: the project's basic details and the project's IAM policy.

On Microsoft Azure, Anthropic receives the Reader role on the subscription. Reader can view the subscription's resources and settings, and it can also view some data, such as logs.

Granting this access takes an admin of the cloud account. For AWS that person is an account admin, for Google Cloud a project owner, and for Azure a directory admin and subscription owner.

An admin may want to rename the role or reshape the setup to match house conventions. Verification checks for exactly the setup that the portal displays, so the admin has to run it as shown, and has to run it in the same account whose ID was entered in the portal.

The end product is a linked cloud account, and the link is not something you can undo on your own. Unlinking goes through your Anthropic account team or Anthropic support.